**Q: Does the Navan plugin for Claude have anything HR-related? I think I saw a couple of tools for that, separate from the expense ones.**

You saw correctly. The Navan plugin's listing in the Claude marketplace includes two tools for HR attributes:

- `company___user_getHrAttributes`
- `company___user_getHrAttributeValues`

These are the only two listed tools with the `company___user_` prefix. Every other tool in the listing starts with `expense___`, followed by `admin_`, `manager_` or `user_`. The two names differ only at the end, where one refers to the attributes and the other to attribute values. The listing shows the names alone, without parameters or a description of which HR attributes are returned.